After an acquisition, Fatima, who manages engineering tools, learns that a colleague reshuffled the GitHub accounts approved for the Claude GitHub App. She needs to know exactly which accounts went on the list and which came off.

In the Claude Compliance API feed (`GET /v1/compliance/activities`), the `github_app_link_allowlist_updated` activity describes changes to that allowlist through two optional arrays. `github_account_ids_added` holds the accounts that the update added, and `github_account_ids_removed` holds those that it removed. The entries are numeric GitHub IDs of organization or user accounts, not logins, and each array holds at most 1,000 entries. An excerpt with sample IDs:

```json
{
  "type": "github_app_link_allowlist_updated",
  "enabled": true,
  "github_account_ids_added": [7001234, 7005678],
  "github_account_ids_removed": [6504321]
}
```

Both arrays are optional, so her script must accept activities that lack one or both.